`temperature`, `top_p` or `top_k` on a call that pins a retired model cannot be settled until the model is replaced. During an upgrade to the `anthropic` Python SDK 1.x, a call whose model has been retired by its platform needs a replacement model first, and that replacement decides whether the sampling setting survives. On API version `2023-06-01`, Claude Sonnet 4.6 accepts the parameters, whereas Claude Opus 4.7 and later Opus models return a 400 for them.